A CLAUDE.md file needs at least 90 points out of 100 to be called comprehensive, current and actionable, which earns an A. Scores of 70-89 get a B for good coverage with minor gaps, and 50-69 gets a C for basic info lacking key sections. Files judged sparse or outdated fall at 30-49, grade D, while those missing or severely outdated land at 0-29, grade F. This scale belongs to claude-md-improver, a skill in the CLAUDE.md Management plugin of anthropics/claude-plugins-official.